Migrating a customer from their own API key to Linked billing (Claude Platform OAuth, beta) takes three steps:

1. Link the customer and store their `connection_id`, which identifies the connection between their Claude organization and their user profile.
2. Stop using their key. Send their requests as your app's operator service account, with `bill_to: "user_profile"` set in `billing_policy`.
3. Delete the API key that you stored, and let the customer know that it's deleted.